Teachers using a school administration assistant ask it to "mark a kid absent." The right tool exists, but it is called `upd_att_rec` and is described as "Mutates ATT table," so lookups in the catalog never surface it.

The Claude API's tool search tool matches against tool names, descriptions, argument names and argument descriptions, so discoverability depends on that text. Names and descriptions should be clear and descriptive, with keywords that match how users describe their tasks. Names should also share a consistent prefix by service or resource, in the style of `github_` or `slack_`, so that one search matches the whole group.

```json
{
  "name": "attendance_mark_absent",
  "description": "Mark a student absent, late or out sick for a class",
  "input_schema": {
    "type": "object"
  },
  "defer_loading": true
}
```

With siblings renamed `attendance_get_report` and `attendance_excuse`, a search for `attendance_` matches all three.